**I'm writing error handling for the call that disables a federation rule for a workspace. Are there any errors specific to it, and where do I find the code?**

The Claude API's Remove Federation Rule Workspace endpoint (`DELETE /v1/organizations/federation_rules/{federation_rule_id}/workspaces/{workspace_id}`) can return the error code `sandbox_egress_restricted`, which comes with HTTP status 403. Read the code from `error.details.error_code` in the response body and compare it with that string.

Your handler should also cover the general HTTP errors, since any Claude API method can return those. You don't need a failure branch for a rule that was already disabled for the workspace: the endpoint is idempotent, and the request succeeds in that case.